The old certificate authority (CA) of a Claude Enterprise MCP tunnel stays unrevoked through most of the switch to a CA that setup added. Three checks have to succeed before an Owner revokes it, in this order:

1. `openssl verify` prints `OK` for the stored CA and the stored server certificate.
2. The install's CA fingerprint matches the CA that setup added.
3. A tool call test through the tunnel passes.

A failure at the first or second check means revoking nothing.